**I put our proxy address in the config that Claude Desktop fetches from our bootstrap URL, and it isn't used. What did I get wrong?**

The delivery channel is the problem. Claude Desktop reads its two proxy keys only from device management (MDM) or a local configuration file, and a value served by a bootstrap URL is not applied. The keys, both strings added in v1.44121.1 (2026-09-02), are `egressProxyUrl` for a proxy server URL and `egressProxyPacUrl` for a proxy auto-config (PAC) URL. Deploy them by plist or registry, or place them under `workspace` in a local JSON file:

```json
{
  "workspace": {
    "egressProxyUrl": "<string>",
    "egressProxyPacUrl": "<string>"
  }
}
```